**Q: I'm writing exhaustive type handling against the Claude Messages API. How many shapes can the content of a code execution tool result take, and what are they called?**

Three. `CodeExecutionToolResultBlockContent` is a union, meaning a value is exactly one of several listed types: `CodeExecutionToolResultErrorObject`, `CodeExecutionResultBlock` or `EncryptedCodeExecutionResultBlock`.

The param counterpart, `CodeExecutionToolResultBlockParamContent`, is also a three-way union: `CodeExecutionToolResultErrorParam`, `CodeExecutionResultBlockParam` or `EncryptedCodeExecutionResultBlockParam`. Watch the naming of the error member. The two result types simply gain a `Param` suffix, while the error type changes its ending from `ErrorObject` to `ErrorParam`.